Receiving a tool's input from the Claude API before it has been fully written means that a client cannot assume it has complete, valid JSON. Handling for partial JSON and for invalid JSON has to be built into the code that reads the stream. This early delivery, and the handling that it demands, is what Fine-grained Tool Streaming involves.